**Rollback in Claude Managed Agents**

Rollback in Claude Managed Agents means pinning new sessions to an earlier version of the same agent. It involves no deploy, because versions are immutable and the older one is still on the server. Callers keep the agent ID and change only the number they pass to `sessions.create`, shown here in the Python SDK:

```python
session = client.beta.sessions.create(
    agent={"type": "agent", "id": AGENT_ID, "version": 1},
    environment_id=ENV_ID,
)
```

`AGENT_ID` is the agent's `id` and `ENV_ID` is the Environment's `id`. The regressed version also stays on the server, so work on it can continue while production runs v1.